The switch out of PgBouncer transaction mode, which comes before upgrading self-hosted Claude Managed Agents to 0.20.0, has two forms. The servers can connect directly to the database, or PgBouncer can stay with its mode changed to session mode. Preparation is the same for both: in the database and any pool, allow 29 connections for each server on Docker Compose, or 58 for each server on Kubernetes. Choose a quiet time, because requests can fail while you switch.